**Granting an MCP server only some of the permissions on offer**

Dana manages a community on Slack and wants Claude Code to read channels, post messages and search. Slack's authorization server advertises more permissions than she wants to hand over.

The setting she needs is `oauth.scopes` in the config of the Model Context Protocol (MCP) server. Scopes are the named permissions in an OAuth login, and this setting pins the ones Claude Code requests during authorization. It is the supported way to restrict a server to an approved subset.

```json
{
  "mcpServers": {
    "slack": {
      "type": "http",
      "url": "https://mcp.slack.com/mcp",
      "oauth": {
        "scopes": "channels:read chat:write search:read"
      }
    }
  }
}
```

The value is one space-separated string, not an array, matching the `scope` parameter format in RFC 6749 §3.3. It takes precedence over both `authServerMetadataUrl` (a configured metadata address) and the scopes discovered at `/.well-known`.